**A whole prompt cache lost to one change in `tools`**

Among the edits that convert async calls to ordinary calls, one invalidates the prompt cache from the very beginning. It is made after the calls are converted, and only for errors whose fix asks for it, such as `does not support async tools` when keeping the model. It also calls for deleting any `tool_removal` or `tool_addition` block pointing at the tool, while past wait calls and their results can be kept. That edit, in the Claude Messages API, is removing the wait tool from `tools`.